# Design note: a cleanup script for Claude API environments

**Goal.** We want a small script that archives an environment through the Claude API's beta Archive Environment endpoint and keeps a record of how that environment was configured.

**Request.** The script targets `api.anthropic.com` and wraps this curl call:

```bash
curl https://api.anthropic.com/v1/environments/$ENVIRONMENT_ID/archive \
    -X POST \
    -H 'Content-Length: 0' \
    -H 'anthropic-version: 2026-10-21' \
    -H 'anthropic-beta: managed-agents-2026-04-01' \
    -H "Authorization: Bearer $ANTHROPIC_API_KEY"
```

**Success path.** On a 200 response the script saves the returned `BetaEnvironment` object, paying most attention to `config`. For the cloud environment in Anthropic's sample response, `config` has three members:

- `type`, with the value `"cloud"`.
- `networking`, an object with `"type": "limited"` and the fields `allow_mcp_servers`, `allow_package_managers` and `allowed_hosts`.
- `packages`, an object with `"type": "packages"` and one list each for `apt`, `cargo`, `gem`, `go`, `npm` and `pip`.

`BetaEnvironment` also represents self-hosted environments, and the shape above comes from a cloud one. The script therefore checks that `config.type` is `"cloud"` before it reads `networking` or `packages`, and otherwise stores the raw JSON.

**Failure path.** The script reads `error.details.error_code` from the response body and branches three ways:

1. `claude_code_key_creator_not_member`, returned with HTTP 400, is reported by name.
2. `organization_on_hold`, also HTTP 400, is reported by name.
3. Anything else falls to a default branch that prints the status and body, since any Claude API method can return the general HTTP errors as well.